For every named step of a business process, four things get recorded: the role involved, the trigger or timing, the detailed instructions, and what the step produces. The matching field labels are Who, When, How and Output, and the same format repeats for each step. This structure is the Detailed Steps section of the standard operating procedure (SOP) template in the `/process-doc` skill, part of the Operations plugin in Anthropic's anthropics/knowledge-work-plugins repository.